**How a chat reply becomes an approval in Claude Code**

A yes or no typed in a chat app counts as a tool approval only when it carries an ID matching a request that Claude Code still has open. That short ID originates with Claude Code, which creates it when the permission prompt opens and notifies the channel's MCP server. The server passes prompt and ID along to the chat app, the remote user answers with the ID included, and the inbound handler turns the answer into a verdict. Those four steps make up the permission relay loop for channels, which are in research preview.